**Where an account switch does and does not delete Claude for Outlook data**

Two events can make Claude for M365 delete Claude for Outlook data when a sign-in ends: a sign-out and a switch to a different Claude account. Not every deployment responds to both. Members of an organization that manages its third-party platform connection from the Enterprise Admin Console are subject to either event. A sign-out alone triggers the deletion in the remaining two cases, which are third-party platform connections without Enterprise Admin Console management and Claude for Government.